**If I move my agent's transcripts from the Redis example store to the Postgres or S3 one, does the code for picking up an old conversation change?**

The resume call stays the same. All three reference `SessionStore` adapters for the Claude Agent SDK for TypeScript (`S3SessionStore`, `RedisSessionStore` and `PostgresSessionStore`) resume a session identically: pass the store as `sessionStore` and the earlier session's ID as `resume` in the options of `query()`.

```typescript
for await (const message of query({
  prompt: 'Continue where we left off',
  options: {
    sessionStore: store,
    resume: 'previous-session-id',
  },
})) {
  // ...
}
```

What differs between backends is how you construct `store`. These adapters are reference code that you copy into your project; they aren't published to npm or maintained as production code.